Anthropic's cost-and-intelligence guide for Claude Platform rests on two default assumptions, each with an exception. The first concerns money: costs are in USD at whatever list prices applied when the benchmark ran, unless a note says something different. The second concerns origin: the measurements are Anthropic's internal runs of the benchmarks, except where an individual reference states otherwise.